**Q: I installed the Bedrock SDK with the commands from the official install instructions, so I must be current. User profile attribution on `bedrock-runtime` should just work, right?**

Check the version first. The install commands for the Anthropic SDK for Claude on Amazon Bedrock (`bedrock-runtime`) can leave you with an earlier release, and an earlier release leaves the request unattributed to your end customer unless you add the ID yourself. In that case, insert `user_profile_id` into the request body by hand, for example through `extra_body`.

Make that your only change to the body. The SDK reads `model` from the body to construct the request URL, and for streaming calls it also reads `stream: true`. If you decide to upgrade instead, first check which models need an earlier SDK version.